**When git downloads objects for a separate working copy**

Mei works in a huge monorepo that she cloned partially, so git holds only some objects locally and normally downloads the rest when they are needed. She has a Bash sandbox configured in Claude Code, and she wants to know when those downloads happen as Claude Code sets up an extra checkout for a task.

That extra checkout is a git worktree. Claude Code 2.1.309 (October 22, 2026) changed worktree creation and reuse so that git no longer fetches objects on demand. The change covered two cases: ordinary clones, and partial clones with a Bash sandbox configured. A partial clone of that second kind fetches the objects first. Mei's setup is the second case, so on 2.1.309 the objects are fetched up front, whether the worktree is newly created or reused.